**Oversized images and unused text slow requests down**

A larger image sent to the Claude API uses more tokens and needs more processing time than a smaller one, and prompt text that a task never draws on still has to be processed. The fix for both is to send only what the task requires: scale images down to the resolution it calls for and delete the unused passages. This approach is called trimming the prompt. An eval should confirm the benefit, since the change can add a call or extra tokens later.